**Seeing token counts by item in Claude Code**

A view sorted by token count makes the larger items easy to spot. Claude Code brought that sorting to its context visualization on December 19, 2025, along with a listing of slash commands and a grouping of skills and agents according to where they come from. These changes shipped in version 2.0.74 and applied to the `/context` command.